`content.input` on a bash `tool_use` block tells your Python code what Claude wants from the Claude API bash tool. Look through `response.content` for blocks of type `tool_use` named `bash`. A `restart` value means restarting the session (the sample kills the process, waits for it and starts a new one) and returning a confirmation. Otherwise, run `command` and keep its output. Here `bash_session` is your persistent shell:

```python
for content in response.content:
    if content.type == "tool_use" and content.name == "bash":
        if content.input.get("restart"):
            bash_session.restart()
            result = "Bash session restarted"
        else:
            command = content.input.get("command")
            result = bash_session.execute_command(command)
```